"AI" gets used for so many different things at her hospital supply company that Dana, a purchasing coordinator, no longer knows which kind a given training is about. Before she signs up for a course, she wants to know its scope.

In Claude Academy's AI Capabilities and Limitations course, the word has a defined meaning: it refers specifically to generative AI. The course draws this line early. After the introductory lesson, and before it covers the four core properties (Next Token Prediction, knowledge, working memory, and steerability), it explains how generative AI differs from other forms of AI. Dana should read the course's claims about those four properties as claims about generative AI.